SPIRE Agent is the first component to query when testing SPIFFE federation with the Claude API. Fetch a JWT-SVID (the workload's signed identity token) from it directly and confirm the claims match what the federation rule expects. Only then integrate the SDK and send a request, as in this Python example, which reads the token from the file at `ANTHROPIC_IDENTITY_TOKEN_FILE` along with `ANTHROPIC_FEDERATION_RULE_ID`, `ANTHROPIC_ORGANIZATION_ID`, `ANTHROPIC_SERVICE_ACCOUNT_ID` and `ANTHROPIC_WORKSPACE_ID`:

```python
import anthropic

client = anthropic.Anthropic()

message = client.messages.create(
    model="claude-opus-5-6",
    max_tokens=1024,
    messages=[{"role": "user", "content": "Hello, Claude"}],
)
print(next(block.text for block in message.content if block.type == "text"))
```

A successful exchange returns an `access_token` starting with `sk-ant-oat01-`.